**Compliance API directory endpoints**

The directory endpoints of the Claude Compliance API describe the structure of a Claude Enterprise organization. They return its linked organizations, the users in each one, the roles defined on each, and its groups with their members. Groups are either role-based access control (RBAC) groups or groups provisioned through SCIM (System for Cross-domain Identity Management). Three common uses are seeding eDiscovery user lists, building reporting dashboards, and reconciling group membership against an external system of record.